`MessageStream.fromReadableStream()` consumes what `stream.toReadableStream()` produces, and together they are the Claude TypeScript SDK's built-in relay from server to browser. Since the SDK handles both ends, an application does not have to invent a wire format, meaning its own encoding for the streamed data. The relay is not a filter. Each event in the stream arrives in the browser, and that includes thinking and tool calls. If users shouldn't see those, send only the text.

```typescript
// Server end
return new Response(stream.toReadableStream());

// Browser end
import { MessageStream } from "@anthropic-ai/sdk/lib/MessageStream";
const received = MessageStream.fromReadableStream(res.body!);
```